Not every Azure subscription can use the default way of hosting Claude Sonnet 5.6 on Microsoft Foundry, and that default, **Hosted on Azure**, also lacks support for some features. The choice matters for another reason too: it sets where your prompts are processed. To make the choice yourself, select a hosting option during deployment by deploying Claude Sonnet 5.6 with **Custom settings**.